Claude usage bundles have one prerequisite: usage credits must be enabled before a bundle can be purchased. Usage credits let you keep using Claude beyond your plan's included limits, and a bundle is a discounted prepayment of those credits. The requirement holds on every plan that offers bundles, meaning Pro, Max, Ultra, and Team. Once credits are on, bundles are bought from Settings > Usage.